Searching meeting transcripts, pulling up conversation records and extracting insights from meetings are the capabilities described for one entry in the Claude marketplace. They come from Otter's MCP Server, an integration with the meeting intelligence platform run by Otter.ai. In the marketplace, the entry is named Otter.ai and carries the tagline "Unlock your meeting intelligence".